`homepage` is a URL string in a Claude Code plugin's `plugin.json` manifest that links to the plugin's documentation or landing page. Suitable targets are a documentation site, a project homepage, a detailed usage guide or installation instructions. The plugin-dev plugin's manifest reference excludes three uses: source code belongs in `repository`, an issue tracker should be included in the documentation, and a personal website belongs in `author.url`.

```json
{
  "homepage": "https://docs.example.com/plugins/my-plugin"
}
```